**An amateur league's fixtures, split between old software and a website**

Match fixtures for an amateur football league live in an ageing desktop program, and results must be posted through a web form. A volunteer developer wants Claude to operate both, and his tool loader crashes because it expects every entry to have a name.

The Claude API's computer use and browser use tools fit the job, and they are declared differently from single tools. Each is a client toolset: one entry in the request's `tools` parameter that has no `name` and declares a fixed set of member tools. The loader has to allow for that missing field.

Optional settings are split across two levels. `cache_control` and `allowed_callers` go on the toolset entry itself. `defer_loading` is set for each member tool instead, so his loader needs a per-member place to put it.